The same crop-planning assistant for farm cooperatives is deployed on Amazon Bedrock for one customer and on Google Cloud for another, both with Claude Opus 5.5. The engineer building its diagnostics wonders whether edited history matters on those platforms, and where to look for the verdict.

It matters on both. Amazon Bedrock, Claude Platform on AWS, Google Cloud and Microsoft Foundry all run the preserved-thinking check, which requires each replayed `thinking` block to match the `system` prompt, `tools` and earlier messages that produced it.

On every platform the response is the only place where the result is visible, so the diagnostics must capture it there. The diagnosis header, which names the cause of the first failing block, cannot be counted on everywhere: each platform decides whether to forward it on a 200. The logging code should cope with its absence.